**Q: Which Opus does Claude Code give me if I don't pick a specific version? And what does it cost?**

Claude Code 2.1.280, released September 22, 2026, added Claude Opus 5.5 and made it the default Opus model. Its model ID is `claude-opus-5-5`, and it came with a 1M context window. The listed price was $4/$20 per Mtok (million tokens), and cache reads were listed at $0.20/Mtok. That cache-read figure belongs to Opus 5.5 alone, because the price of a cache read differs from model to model. To see whether your installation is on 2.1.280 or later, run:

```bash
claude --version
```